Evidence gathering and synthesis are handled by AI agents, some of them built on Claude, and so a report that needed two to four days of manual work is now finished in hours. The reports in question are the threat intelligence reports that Doppel, the social engineering defense company, writes for its customers. The time comparison comes from Anthropic's case study of Doppel.